To draw chart 01 (Stock Price Performance), past share prices have to be pulled from outside the company research and financial model, for example from Yahoo Finance, Bloomberg or a similar provider. Chart 34 (Historical Valuation Multiples) also draws on outside figures, though access to that historical valuation data is optional. Together these two feeds make up the external market data used by Task 4, Chart Generation, in the initiating-coverage skill of the equity-research plugin in anthropics/financial-services.